A museum-archive project wants Claude to write exhaustive catalog essays, so it raises `max_tokens` to a very large value. The essays go straight into a database, and the team has no wish to rewrite its save routine around fragments of text.

For Claude Messages API requests with large `max_tokens` values, the Anthropic SDK requires streaming to avoid HTTP timeouts. That requirement doesn't force any event handling. The SDK's streaming call keeps the HTTP connection alive with server-sent events, and a message-accumulation helper then collects all events into a complete `Message` object, identical to what `client.messages.create()` returns.

In the Python SDK, the pair is `client.messages.stream()` and `stream.get_final_message()`. The team changes only the call that fetches the response, and the save routine keeps receiving the same kind of `Message` as before.